Which deployment gets executed by a Run Deployment Now call on the Claude API (beta) is decided by the URL. The caller places the deployment's unique identifier, a string, into the path `POST /v1/deployments/{deployment_id}/run`. No other path parameter exists for this endpoint; the one slot that holds the identifier is called `deployment_id`.